Claude Opus 5.5, Opus 5, Opus 4.8, Sonnet 5.5, Sonnet 5 and Haiku 5.5 support keep-tail compaction on every platform that lists the feature. Keep-tail compaction is the Messages API beta that summarizes older turns and sends the recent ones word for word after the summary block. The platforms are the Claude API, Amazon Bedrock, Amazon Bedrock (bedrock-runtime), Claude Platform on AWS, Claude Models on Google Cloud (Google managed), and Microsoft Foundry in both its Anthropic-hosted and Azure-hosted forms.